To see whom a member-owned Plugin has been shared with, an organization using the Claude API can request the list of shares that the Plugin's owner has handed out. That list begins with the newest grant and continues back to older ones. The operation that provides it is called List Plugin Shares, and it is a GET request with the Plugin's ID placed in the path:

```
GET /v1/organizations/plugins/{plugin_id}/shares
```